`/skill-doctor` is a Claude Code command added in 2.1.261. It shows which loaded skills go unused and what they cost in context, so that you can prune them.

```
/skill-doctor
```

The same version added the `--append-subagent-system-prompt-file` flag, which reads the subagent system prompt from a file. That flag is intended for prompts too large to pass on the command line.